**How the executor changes what an advisor is worth**

In the advisor architecture, one Claude model, the executor, carries out the task and consults a second model, the advisor, along the way. Advice is billed, but it can reduce what the executor spends. Two measurements on Anthropic's internal 370-task agentic-coding benchmark show how much that offset varied.

The first ran on August 24 to 25, 2026, with Claude Opus 5 executing and a pre-release snapshot of Claude Fable 5.1 advising. The executor spent $1.26 USD less per attempt than Claude Opus 5 alone at its default effort, against $2.47 USD for consultations, so the saving covered about half of the advice. At $6.21 USD per attempt, this was the most accurate configuration measured at the time.

The second ran on September 19 to 20, 2026, with Claude Opus 5.5 at `high` effort and the released Claude Fable 5.1. Here the offset nearly vanished. The executor cost $1.36 USD per attempt with advice and $1.38 USD without it at `high`, while consultations came to $1.55 USD. The pairing scored 90.1% at $2.92 USD per attempt, which is 3.5 points above Claude Opus 5.5 alone at its default, `medium`, for about 3.5 times the money.

Time is a separate charge. Consultations add about one or two extra frontier-model calls per task, and each lies on the critical path, meaning that the task waits for it. The August pairing averaged about two consultations per attempt. The Claude Opus 5.5 pairing asked for 1.39 and got 1.35.